A platform engineer at a logistics company had two questions from her team. One developer wanted to switch off interleaved thinking. Another was puzzled that Claude Code named one Sonnet model on his Bedrock setup while a colleague on the Console saw a different one.

Both points trace to Claude Code 1.0.1. That release added `DISABLE_INTERLEAVED_THINKING`, which gives users the option to opt out of interleaved thinking, so the first developer has a named switch for exactly that. It also improved model references so that they show provider-specific names: Sonnet 3.7 for Bedrock and Sonnet 4 for Console. The second developer's mismatch reflects that change, since in 1.0.1 the name shown depends on which provider the session runs through.